**Q: First time using Claude in Chrome for shopping. What do I need to set up before asking for a product comparison?**

Two things need to be in place once the extension is installed. First, give Claude the products: either tell it which ones you want to compare, or open each product page in its own browser tab. Second, log into Google Docs, because that is where Claude in Chrome drafts the comparison. You don't have to click through the tabs for it or paste in any specs. Claude navigates between the tabs on its own, so your job is only to make sure everything is accessible in your browser.